Scrolling through raw text files was how Noor, a graduate student in evolutionary genomics, had been checking a multiple-species alignment and a list of variants on chromosome 7. It was slow and easy to lose her place.

Two interactive viewers in Claude Science, opened on a computer, replace that scrolling. The sequence alignment viewer reads `.aln`, `.sto` and `.afa` files, and in it Noor can search the sequences and change how they're colored. The genome track viewer reads `.vcf`, `.bed`, `.gff3` and `.gtf` files; there she can jump straight to a position and zoom in on variants, genes or regions. A file over 10 MB opens as text instead, so for a large variant file she asks Claude for a smaller one, such as a single region of the genome.